Lucía hears that her employer now manages Claude Code centrally and tries it early. She runs `claude auth login`, picks the company's organization, and gets this message:

```text
You chose an organization that is managed in Anthropic's Enterprise Admin Console
```

Claude Code doesn't save her sign-in. The cause is a switch in the Enterprise Admin Console, **Allow sign-in from Claude Code in terminals and IDEs**, which is off by default. While it's off, a developer who tries to sign in sees that message.

An administrator has to turn the switch on, either for everyone or in a group's policy, and click **Save changes**. Lucía can then sign in again. The switch doesn't affect Claude Desktop, whether it is on or off.